AGENTS.md support in Claude Code, Anthropic's terminal-based agentic coding tool, reached more environments in version 2.1.281. The release changed the support so that it also works on Amazon Bedrock, Google Vertex AI, Microsoft Foundry and LLM gateways. Sessions with telemetry disabled were added in the same change, which makes five settings newly covered by that one changelog entry.